When a marketing automation isn't working and the user wants to find out why, the ActiveCampaign plugin for Claude has a component intended for that debugging. The same component applies when someone wants to create a drip sequence, set up a trigger or build a workflow. Its job covers the design, troubleshooting and optimization of marketing automations, and its name is `automation-builder`.